An internal HR handbook bot uses the Claude API to find the right policy, work out an employee's remaining leave, and return the result as a table. Prompt B scores well below prompt A, and the developer wants to know which step got worse. Every failed case simply shows 0.

Anthropic's eval health checklist describes the cause. A case that needs retrieval and reasoning and formatting shows 0 whenever any one of them breaks. Such combined cases are fine for a headline number, the single overall score. They are a problem when the aim is to learn why variants differ.

For diagnosis, the guideline is one capability per case. The developer can write separate cases for finding the policy, for computing leave from a supplied policy, and for producing the table from supplied figures. The scores then locate the step where prompt B falls behind.